**aws-samples/anthropic-on-aws and Claude apps gateway**

The aws-samples/anthropic-on-aws GitHub repository contains Claude apps gateway samples that AWS maintains for various customer environments. They are at https://github.com/aws-samples/anthropic-on-aws/tree/main/claude-apps-gateway. The README for the Claude apps gateway on AWS example in the anthropics/claude-code repository (`examples/gateway/aws`) lists these AWS-maintained samples as a related resource, next to its link to the deployment walkthrough.